The QuickDesign UGC video pipeline document lists visual coherence among the advantages of its multi-segment Seedance 2.0 reference-to-video method over legacy text-to-speech and lipsync chains. It describes the angle and framing changes between segments as intentional cinematography. In the document's view, the cuts feel like a director's choice, and the voice character stays one person from the first segment to the last.